For `mcp_oauth` credentials, the OAuth type stored in Claude Managed Agents vaults for MCP servers, periodic re-resolution does one extra job: it refreshes the access token when that token has expired. Refreshing is not always possible. The refresh token may be invalid, or the OAuth server may return an irrecoverable error. In those cases the platform emits the `vault_credential.refresh_failed` webhook event. Managed Agents, including vaults, is in beta.